**Q: I printed an embedding while building RAG for Claude on Vertex AI. I heard one number measures how happy the text is and another how much it's about oceans. Where's the lookup table for which is which?**

Those labels were never real assignments. Each number in a text embedding, the list of numbers that represents a text's meaning, is essentially a score for some quality or feature of the input. However, it is not known what each specific number represents. The embedding model learns these features during training, and they are not explicitly labeled or interpretable to people. Descriptions like "how happy the text is" or "how much the text talks about oceans" are only conceptual examples that help you picture the idea. A RAG (retrieval-augmented generation) system uses embeddings by comparing them mathematically.